Five parts of an agent's configuration can be changed for one session in Claude Managed Agents (beta): the model, the system prompt, the tools, the MCP servers, and the skills. Their field names are `model`, `system` (`system_` in Ruby), `tools`, `mcp_servers`, and `skills`. They sit next to the agent's `id` and, when a specific version is wanted as the base, a `version`; without one the latest version applies. The object holding all of this has the type `agent_with_overrides`.